**Comparison: Where Tanium Cloud Sends Its Endpoint Data**

Tanium Cloud, an endpoint security and management product sold through the Claude Marketplace, connects to other systems in two ways: through general interfaces that are open to any AI consumer, and through named integrations with Microsoft products.

**General interfaces.** The Claude Marketplace listing says that Tanium Cloud can feed real-time endpoint data to any AI agent, workflow or security frontier model. Two channels carry this data: open APIs and MCP (Model Context Protocol).

**Microsoft integrations.** Each Microsoft product has a different relationship with Tanium Cloud.

| Microsoft product | What Tanium Cloud does |
|---|---|
| Microsoft Security Copilot | Surfaces Tanium data and skills |
| Microsoft Sentinel | Streams endpoint telemetry to it |
| Microsoft Defender XDR | Enriches it |
| Microsoft Entra ID Conditional Access | Feeds device posture to it |
| Microsoft Intune | Supports co-management |

The first four rows make up the integration with the Microsoft security stack. The last row concerns device management: Tanium Cloud supports Intune co-management for unified, real-time device management across an organization's estate, meaning its full set of managed devices.

**How the two differ.** The API and MCP route is defined by the kind of consumer, and the listing places no vendor limit on it. The Microsoft route is defined product by product, with a specific type of contribution stated for each. Both relate to the listing's underlying claim that Tanium provides accurate, real-time visibility and machine-speed control over every endpoint at any scale, with a real-time view of the whole estate available in seconds.